A data engineer at a solar-panel installer wrote a sanity check on a simple assumption: during the two weeks when event recording was switched off, the export should contain zero rows. The check fails, because a handful of entries are dated inside that window.

The export reads the Activity Feed, the Compliance API's record of organization activity. Turning the Compliance API off pauses most recording, but Access Transparency events are an exception. For an organization enrolled in Access Transparency, these events are recorded even while the Compliance API is off, and the feed can include some from before it was first enabled.

The `org_compliance_api_settings_updated` activity that logs the disable in Claude Console is recorded too. The engineer should allow both kinds of entry in the check. Other activity from those two weeks was not recorded and cannot be recovered.